**We planned to alert on memory sync problems by watching session events. Will every memory store failure show up there?**

It won't, so watch the worker logs as well. On self-hosted workers for Claude Managed Agents (beta), each kind of memory store failure surfaces in its own place.

A sync failure goes into the worker's log. The worker does not report it to the session, so an alert built on session events would miss it.

A write refused by a read-only store does reach the agent, which receives it as a tool error.

Mount failures resemble sync failures in this respect. The worker logs the problem and fails the work item, while the session emits no error event and stays idle.